**Holding an instruction until the user's turn arrives**

Claude has just replied, and the application decides that an instruction needs to change. The conversation ends on an assistant turn, so the instruction can't be appended yet. The application waits for the next user message, which may be one carrying tool results, and then puts the instruction directly after it as a `role: "system"` message. This ordering comes from the placement rules for mid-conversation system messages in the Claude API, which apply on Claude models that accept system messages. Violating them earns the request a 400 error.